**Writing an allowlist of newer Claude models that can use thinking. Which 5-series names go in, and does the Mythos preview count?**

Yes, `claude-mythos-preview` counts. Thinking, which lets Claude reason before it answers, is supported on that model and on thirteen 5-series models across five families:

- Fable: `claude-fable-5-2`, `claude-fable-5-1`, `claude-fable-5`
- Mythos: `claude-mythos-5-2`, `claude-mythos-5-1`, `claude-mythos-5`
- Opus: `claude-opus-5-6`, `claude-opus-5-5`, `claude-opus-5`
- Sonnet: `claude-sonnet-5-6`, `claude-sonnet-5-5`, `claude-sonnet-5`
- Haiku: `claude-haiku-5-5`

With the preview model included, this part of your allowlist has fourteen entries. The version numbers differ between families: Fable and Mythos run 5, 5-1 and 5-2, Opus and Sonnet run 5, 5-5 and 5-6, and Haiku has a single 5-series entry.